When a Slack workspace was set up in Claude Tag is recorded regardless of the route by which the setup happened. That timestamp holds steady for as long as the workspace keeps the same `id`. In Terraform, the Anthropic provider's `anthropic_beta_claude_tag_slack_workspaces` data source reports it on every entry of its `items` list, in the read-only attribute named `created_at`.